Message card components are the building blocks of rich, interactive Zoom chatbot messages. The Zoom plugin's Team Chat skill lists ten: `header` (title and subtitle), `message` (plain text), `fields` (key-value pairs), `actions` (buttons), `section` (colored sidebar grouping), `attachments` (images with links), `divider` (horizontal line), `form_field` (text input), `dropdown` (select menu) and `date_picker` (date selection).